Henrik builds a Claude agent that reconciles a year of invoices for a furniture workshop. He has given it note-keeping and is now drafting reminders such as "look at your notes first" and "write down how far you got," unsure whether the agent would otherwise be told.

The Claude API covers both when the memory tool, which lets Claude save notes in files outside the conversation, is in the request's tools list. The API then adds text to Claude's system prompt that starts with this line:

```text
IMPORTANT: ALWAYS VIEW YOUR MEMORY DIRECTORY BEFORE DOING ANYTHING ELSE.
```

The added text also tells Claude to record progress in memory during the task, because its context window might be reset at any moment. Henrik should still say which specific details to save, since memory can return only what was saved there.